**I assumed that writing a skill for Claude meant working around things Claude can already do, like running code or making documents. Are skills kept separate from those built-in features?**

They aren't. Anthropic's "Complete Guide to Building Skills for Claude" says skills work well with Claude's built-in capabilities, and it names code execution and document creation as examples. A skill is a set of instructions in a simple folder that teaches Claude how to handle a specific task or workflow, so it can be used together with those capabilities. One of the guide's sample workflows fits this pairing: creating documents that follow your team's style guide.